Teams that prefer automation to clicking through the Claude Console can script how an AWS KMS key is added to their Claude Platform organization and attached to a workspace. This part of configuring customer-managed encryption keys (CMEK) comes after the key is created in AWS. The tool for scripting it on Claude Platform is the Admin API.